An on-call engineer, Masato, built a status page that shows when his company's telemetry export last succeeded and what its latest error was. It reads those values from Terraform, and he needs to know what to edit before upgrading.

Anthropic Terraform provider 0.3.0 (2026-12-16) made a breaking change here by removing deprecated fields from beta telemetry destinations. The beta resource, `anthropic_beta_telemetry_destination`, no longer sends a beta value by default and has the same fields as the generally available API.

Three fields moved one level down. `last_error`, `last_error_at` and `last_success_at` are now read under `delivery_health.traces` instead of directly under `delivery_health`, so Masato points his expressions at the new location. The API's response to a delete also changed: it carries `telemetry_destination_id` instead of `id`, which matters for anything of his that reads that response.